Equity raised in Year 0 should match beginning equity capital in Year 1, and the change in common stock and additional paid-in capital on the balance sheet should match equity issuance in financing cash flow. Monthly closing cash should equal annual closing cash. Prior retained earnings plus net income plus stock-based compensation, minus dividends, should equal the balance sheet's ending retained earnings. Written as differences that equal zero, these join the balance, cash tie-out and net income checks as the core linkages of the 3-statement-model skill in anthropics/financial-services, which points to references/formulas.md for details.